"This widget isn't available for this account" is the message a custom Claude for iOS widget shows after you change to a plan without widgets. It appears the next time you open the Claude app. Custom widgets, which Claude makes in a chat, are in beta on the Pro, Max, and Ultra plans. If the widget has a scheduled task and your new plan has no scheduled tasks, the task is saved but won't run. If the new plan does have scheduled tasks, delete the widget's task under Scheduled.